**Q: We want Claude Tag to stay off in one of our Slack workspaces. A colleague warned me that just omitting the on/off flag from the Terraform config could actually switch it on. Is that true?**

Your colleague is right. When `enabled` is left out of, or removed from, the `settings` of an `anthropic_beta_claude_tag_slack_workspace` resource in the Anthropic Terraform provider, Terraform clears the stored value, and the setting is then inherited. Claude is on when nothing sets `enabled`, so clearing a stored `false` can turn Claude on. To keep Claude off, write the value explicitly:

```terraform
settings = {
  enabled = false
}
```

This matters on the first apply too, because a workspace connected in claude.ai stores `enabled = false` until Claude Tag is launched there.